**`user` turns and mid-conversation system messages as instruction channels**

The `user` turn and the mid-conversation system message are the two places where a developer on the Claude API can put instructions that would otherwise end up in a tool result. With the first, the instructions come after the `tool_result` block. The second is an option only on supported models. Either one keeps the directions out of `tool_result` content, where Claude is trained to treat instructions as potentially untrusted third-party content and may refuse them or ask the user for confirmation.